An app that stores user locations as full country names has to convert them before localizing Claude's web searches. The United States becomes `US`, a two-letter ISO 3166-1 alpha-2 code, and a code that the Claude API does not support triggers a 400 error. Time zones are expressed as IANA IDs like `America/Los_Angeles`. These values fill the `country` and `timezone` fields of `user_location` on the web search tool:

```json
{
  "type": "web_search_20250305",
  "name": "web_search",
  "user_location": {
    "type": "approximate",
    "country": "US",
    "timezone": "America/Los_Angeles"
  }
}
```